After a Claude API prompt has been arranged so that its steadiest content renders first and its most volatile content renders last, two prompt-caching tasks remain. One is deciding where to put `cache_control` markers, and the answer is wherever one level of stability ends and the next begins, called a stability boundary. The other is reviewing the code for anything that still changes the prefix bytes without being noticed, which is the audit for silent invalidators.